Designers ask an accessibility helper things like "what exactly does the standard say about focus indicators?" They want the actual passage. Search snippets cut off before it, and the developer's fallback, loading every result in full, pulls in many pages that turn out to be irrelevant.

Claude Platform's cite-then-fetch pattern pairs web search with web fetch and avoids fetching everything upfront. Search surfaces candidate URLs. Claude inspects the snippets, picks the two or three results that look relevant, and fetches only those.

```json
{
  "tools": [
    { "type": "web_search_20260209", "name": "web_search" },
    { "type": "web_fetch_20260209", "name": "web_fetch" }
  ]
}
```

The pairing suits answers that live in long-form content such as documentation pages, articles and specifications. With the complete page in hand, Claude can cite specific passages that a snippet can't fully capture.